**Q: I'd like `work.poller()` in Python to peek at the queue and come right back with no waiting. Should I just omit `block_ms`?**

Omitting it gives you the default, which is a 999ms long-poll. For a non-blocking check of a self-hosted Claude Managed Agents work queue, pass an explicit null value to the option:

- Python: `block_ms` set to `None`
- TypeScript: `blockMs` set to `null`
- Go: `BlockMs` set to `param.Null[int64]()`

The option controls how many milliseconds each poll waits for work before returning. Any number that you supply has to be between 1 and 999, so `0` is out of range. The helper still polls again automatically, and the separate `drain` option is what ends polling on an empty queue. Managed Agents is in beta (`managed-agents-2026-04-01`).